**How to move a Claude API integration from Claude Fable 5.1 to Claude Fable 5.2**

Change the model ID from `claude-fable-5-1` to `claude-fable-5-2`, then review the four breaking changes below. Much carries over. On both models thinking is always on, effort defaults to `high`, prefill and sampling parameters are unsupported, a forced `tool_choice` returns a 400, and a response can end with the `refusal` stop reason. The tokenizer, the 512-token cache minimum, the 1M context window and the 128K maximum output are also unchanged.

**Step 1: stop rewriting earlier turns.** Editing conversation history invalidates thinking blocks, the content blocks that carry a model's reasoning. Claude Fable 5.2 enforces the history-editing check for every account, so an integration that escaped enforcement on Claude Fable 5.1 is now covered. Its thinking blocks also work only in the account that produced them or in one linked to it.

**Step 2: review paths back to older models.** No earlier-released model can read thinking blocks from Claude Fable 5.2, and that includes Claude Fable 5.1. The forward direction works: Claude Fable 5.2 reads earlier models' blocks on the Claude API and, where offered, on Google Cloud Vertex AI.

**Step 3: replace the computer use tool.** Claude Fable 5.2 answers `computer_20251124` with a 400 on every platform other than Amazon Bedrock. Switch to `computer_toolset_20260801`.

**Step 4: check the advisor.** With the advisor tool, the model doing the task is the executor and the model it consults is the advisor. An executor running Claude Fable 5.2 accepts just two advisors, `claude-fable-5-2` and `claude-mythos-5-2`, so any other configured advisor ID has to change.